Malik runs telecom for a hotel group. His script must attach new numbers to the front desk's automated answering line, detach one retired number from another, and strip every number from a third.

The Zoom Phone API has an operation for each job, according to the Phone reference in the Zoom plugin, a partner-built Claude plugin in anthropics/knowledge-work-plugins:

```
POST   /phone/auto_receptionists/{autoReceptionistId}/phone_numbers
DELETE /phone/auto_receptionists/{autoReceptionistId}/phone_numbers
DELETE /phone/auto_receptionists/{autoReceptionistId}/phone_numbers/{phoneNumberId}
```

POST assigns phone numbers to an auto receptionist (`assignPhoneNumbersAutoReceptionist`). The two DELETE calls differ only in the final path segment. Without `phoneNumberId`, the call unassigns all of the receptionist's numbers (`unassignAllPhoneNumsAutoReceptionist`). With it, the call unassigns one number (`unassignAPhoneNumAutoReceptionist`). For the retired number Malik uses the longer path, since the shorter one would unassign everything.